**The structure of a contact profile in the Common Room contact-research skill**

The Common Room plugin, a partner-built plugin in the GitHub repository anthropics/knowledge-work-plugins, connects Claude to Common Room's MCP server. Its contact-research skill handles questions about one specific person and gives Claude a template for the answer. The template is headed "[Contact Name] — Profile" and has nine parts in this order:

1. Overview
2. Details
3. Scores
4. Recent Activity
5. Website Visits
6. Spark Profile
7. Segments
8. Account Context
9. Conversation Starters

A finished profile need not contain all nine. The skill tells Claude to include only those parts for which Common Room returned data and to omit the rest. Five parts carry an explicit condition in the template: Scores, Recent Activity, Website Visits, Spark Profile and Segments each appear only if the matching data came back. Spark is the research in Common Room that supplies a contact's professional background, influence signals and persona.

The first three parts establish identity and standing. Overview is two sentences covering who the person is, their role and their relationship status. Details is a list of five items: title, company, email, LinkedIn URL and other profiles, where other profiles means Twitter/X, GitHub and a CRM link if one is available. Scores presents all scores as raw values or percentiles.

Longer supporting material sits in a separate reference file, `references/contact-signals-guide.md`. That file holds full field descriptions, a Spark persona guide and principles for conversation starters.